Real estate agents upload scanned floor plans to a listing tool, which extracts room names and dimensions. The plans are packed with small labels, and some scans arrive flipped, smeared, or speckled. The developer keeps a fragile script that tries to clean them up beforehand.

Claude Fable 5 addresses both difficulties. Compared with Claude Opus 4.8, it interprets dense technical images with substantially higher accuracy, and the same holds for web applications and detailed screenshots. It often uses fewer output tokens while doing so.

For the damaged scans, Claude Fable 5 is trained to use bash and crop tools to handle flipped, blurry, or noisy images. The developer can make those two tools available to the model alongside the floor plan, then test whether the cleanup script still adds anything.